**I already turned on the claude.ai option that allows API keys from other organizations. Shouldn't that cover sessions behind our self-hosted Agent Proxy too?**

No. That claude.ai setting has no effect on sessions that run behind the self-hosted Agent Proxy, so a program in such a session can still get a 403 when it calls the Claude API with another organization's key. For proxied sessions, the allowance lives on the proxy itself. Put the organization's full ID (a UUID) in `SELF_HOSTED_AGENT_PROXY_EXTRA_ALLOWED_ORG_IDS` on each copy of the proxy, then restart it. Add only organizations under your control, since any session behind the proxy can send data to one that is listed.